**Revisiting settings and metrics in a Claude rollout**

*We set our Claude policies at launch and track logins and hours saved. Anything missing?*

Two things. Configuration shouldn't be treated as permanent. Plan to revisit your connectors (which give Claude access to your tools) and your governance posture (how freely skills and plugins get shared) once you have usage evidence. A working proof point de-risks the next approval better than another security review does.

Measuring only time saved or login counts is also a pitfall. Think through what ROI on Claude means for your business, and define outcome-based measures alongside productivity measurement, including net new work completed and qualitative feedback on use cases.